An industry analyst is trying to judge whether businesses are really building their own links between AI models and company software, or whether it is still mostly talk. She needs a number with a time frame attached.

Anthropic's Workato case study offers one. Workato's customers created over 800 custom MCP servers in eight months; an MCP server is a connection through which an AI model such as Claude reaches business systems. More than 150 of those servers were created in the last month of that period alone. The case study reads this as rapidly accelerating adoption and surging enterprise demand for AI-to-business connectivity. The count covers servers made by Workato's customers, separate from the 100+ managed server templates that Workato itself provides.